**What string should I hand to my `approve` function for MCP tools? For ordinary agent tools I pass `call.name`. Rust, Claude Managed Agents beta.**

Build a combined name from the server and the tool. The `AgentMcpToolUse` event has a `mcp_server_name` field beside `name`, so join the two with a slash and pass the result, together with `call.input`, to your check:

```rust
Event::AgentMcpToolUse(call) if call.evaluated_permission == Some(Permission::Ask) => {
    let name = format!("{}/{}", call.mcp_server_name, call.name);
    confirm(&call.id, approve(&name, &call.input)).await?;
}
```

`Event` stands for `BetaManagedAgentsStreamSessionEvents` and `Permission` for `BetaManagedAgentsAgentEvaluatedPermission`. The guard limits the arm to calls paused for approval, and `confirm` is your helper that sends `user_tool_confirmation`. Your `approve` should ask a person or apply a rule, and deny if the run is unattended.